`max_tokens` is the hard limit in a Claude Platform request that uses extended thinking, the deprecated thinking type `"enabled"`. The thinking budget, `budget_tokens`, doesn't play that role: nothing is enforced when it is used up, and actual use can land below the value or above it. One value of `max_tokens` is refused outright. Sending `max_tokens: 0` with extended thinking returns a 400 error, so cache pre-warming isn't possible on such a request.